**How to move a Claude Pro plan from monthly to annual billing**

A Claude Pro plan subscriber who pays month by month can save money on the subscription by changing to annual billing. The change is made in the billing settings and takes five steps.

1. Go to Settings > Billing.
2. Find your Pro subscription details and click "Adjust plan" next to them.
3. On the upgrade page, select "Get Pro annual plan."
4. Read the annual price, which appears on the next screen.
5. Click "Confirm subscription."

Step 4 is the place to check the cost. The annual price is displayed after you select "Get Pro annual plan" and before you click "Confirm subscription," so you see the amount ahead of confirming.

The switch takes effect as soon as it is confirmed. The billing period, meaning the length of time that each payment covers, changes from monthly to annual immediately. It does not wait for the current month of the subscription to run out. If you follow these steps partway through a monthly period, your Pro plan is on annual billing from that same day.